**The bootstrap call time limit in Claude for M365**

A bootstrap call is the request that Claude for M365 (the Claude Office add-ins deployed through third-party platforms) makes to the organization's bootstrap endpoint. Each one has 10 seconds in total, covering both getting the user's Microsoft Entra token, when the add-in uses one, and receiving the response. The exception is the call made while setting up a new connection, for example at first use or after a sign-out. When the add-in loads with an existing connection and the call exceeds 10 seconds, it has no admin-provisioned skills until a later bootstrap call succeeds.